Keeping track of two Compose projects is part of moving a Claude Enterprise MCP tunnel host to new containers without a gap. The current project's name is read from the `name:` line of `docker compose config`, and the new one is `mcp-tunnel-` followed by the output of `date +%s`. They are stored as `OLD` and `NEW`:

```bash
OLD=$(docker compose config | sed -n 's/^name: //p'); NEW=mcp-tunnel-$(date +%s)
```

Stay in one shell in the deployment directory for the whole procedure, where commands such as `docker compose -p "${OLD:?}" down` rely on these variables.